A support engineer named Wei drafts a troubleshooting article. It describes a fix in three paragraphs of prose without showing what to type, and it includes a long installation passage pasted in from another page. A reviewer flags both and Wei asks what to do instead.

The `documentation` skill in Anthropic's Engineering plugin has a principle for each problem. "Show, don't tell" means using code examples, commands and screenshots, so Wei replaces the three paragraphs with the actual command and a screenshot of the result. "Link, don't duplicate" means referencing other docs instead of copying them, so the pasted passage comes out and a link to the installation page goes in. These are the third and fifth of the skill's five principles, and both serve its stated aim of clear, maintainable technical documentation.